Latency, tokens, or reliability: these are what a team loses by picking the wrong workflow pattern for its AI agents, according to Anthropic. After working with dozens of teams that build agents, the company found that just three patterns account for the vast majority of production use cases. It named them sequential, parallel, and evaluator-optimizer in its article on agent workflow patterns dated March 5, 2026.